**Q: I hit a bug in the TinyFish plugin for Claude. I assume its feedback feature sends a private email to their support team?**

No, it doesn't work through email. The `feedback` component of the TinyFish plugin files structured feedback about TinyFish by creating a GitHub issue on the repository `tinyfish-io/tinyfish-cookbook`. Bug reports like yours are one of the kinds of feedback it is meant for. The TinyFish listing in the Claude marketplace also names confusing setup steps, missing features and a doctor diagnostic report. That last item refers to `doctor`, the component that diagnoses and repairs a TinyFish setup's MCP registration, auth and connectivity.